Remembered approvals live inside the `confirm` callable that recorded them, so sharing one callable would share its approvals. With the beta browser toolset in the Claude Python and TypeScript SDKs, each user should get a separate toolset, and each toolset a fresh callable holding no approvals. A factory such as `makeConfirm()` (Python: `make_confirm()`), called once per toolset, provides that.

```typescript
// MyBrowser is your driver subclass; makeConfirm is your factory,
// which returns a confirm callable with an empty set of approvals
const browserA = new MyBrowser(backendA, { confirm: makeConfirm() });
const browserB = new MyBrowser(backendB, { confirm: makeConfirm() });
```